Three questions keep coming back at a regional insurer's quarterly planning meeting. The head of IT is asked whether to keep patching the old systems, whether to move the code to a different language, and whether to break up the one large application that runs everything.

These are the same choices that Anthropic's Code Modernization Playbook lists when it says IT and engineering organizations are at a crossroads. The playbook frames each as a pair. An organization can maintain legacy systems or upgrade them. It can keep the lights on or allocate engineering resources to migrating its codebase to Python or Java. It can stay with a battle-tested monolith, the single large application, or begin what the playbook calls the complex journey of decomposing it into microservices.